**Q: I'm new to Anthropic's claude-for-legal repository. The commercial contracts plugin has a skill called review-proposals. What is it for?**

The `review-proposals` skill is part of the Commercial Counsel plugin (`commercial-legal`) in the GitHub repository anthropics/claude-for-legal. It lets an attorney review pending playbook update proposals and approve or reject them. The proposals come from the plugin's playbook-monitor agent. Changes that the attorney approves are then applied to the team's practice profile, the file that the plugin's cold-start interview writes after asking about the team's playbook positions and escalation rules. The monitor agent suggests the updates, the attorney decides on each, and the skill applies the approved ones.